The Anthropic access token minted by Workload Identity Federation is short-lived, looks like `sk-ant-oat01-...`, and acts on behalf of the service account that the federation rule targets. A federation rule binds an identity provider to a service account. To obtain the token, the SDK posts the workload's signed JWT to `POST /v1/oauth/token` using the RFC 7523 `jwt-bearer` grant. Anthropic verifies that JWT against the issuer's JWKS (its public signing keys) and against the rule's match conditions, and returns the token only after both verifications pass.